**`CMA_MAIL_HOST` or `CMA_MAIL__HOST`? I can never remember the underscore count for self-hosted Claude Managed Agents.**

The second one is right. Start from the setting name, uppercase it, add the `CMA_` prefix and turn the dot into two underscores. For the seven email settings, that gives:

```text
mail.host        CMA_MAIL__HOST
mail.port        CMA_MAIL__PORT
mail.from        CMA_MAIL__FROM
mail.recipients  CMA_MAIL__RECIPIENTS
mail.username    CMA_MAIL__USERNAME
mail.password    CMA_MAIL__PASSWORD
console.url      CMA_CONSOLE__URL
```

A single underscore follows `CMA`, and the double underscore sits between the section name and the key. If you run the server on Docker Compose or Kubernetes, the variable that you should set is `CMA_MAIL__PASSWORD`, because the password is environment only. The other six belong in the settings file on those platforms.